**One error helper or one per failure type?**

*Refactoring our Claude text editor tool handler. Do missing files, bad matches and permission problems each need their own response structure?*

No, one builder function serves them all, because only the error text differs. A failed `str_replace_based_edit_tool` call goes back through the Messages API as a message with `"role": "user"`. Its `content` holds a block of `"type": "tool_result"` with three more fields: the `tool_use_id` of the call that failed, the error text in `content`, and `"is_error": true`.

```json
{
  "role": "user",
  "content": [
    {
      "type": "tool_result",
      "tool_use_id": "toolu_01A09q90qw90lq917835lq9",
      "content": "Error: Permission denied. Cannot write to file.",
      "is_error": true
    }
  ]
}
```

Take `tool_use_id` from the `id` of Claude's `tool_use` block, and swap in the text that describes the specific failure.